**The `tool_use` content block in a text editor response**

A `tool_use` block is how a Claude Messages API response conveys a call to the text editor tool. It has an `id`, a `name` and an `input`, and a short `text` block can come before it in `content`. The response's `stop_reason` is then `"tool_use"`. An abridged response from `claude-opus-5-6`:

```json
{
  "stop_reason": "tool_use",
  "role": "assistant",
  "content": [
    {"type": "text", "text": "I'll help you fix the syntax error in your primes.py file. First, let me take a look at the file to identify the issue."},
    {
      "type": "tool_use",
      "id": "toolu_01AbCdEfGhIjKlMnOpQrStU",
      "name": "str_replace_based_edit_tool",
      "input": {"command": "view", "path": "primes.py"}
    }
  ]
}
```